Before an event is marked as possibly triggering a material-adverse-change (MAC) or material-adverse-effect (MAE) condition, two steps are required: take the defined term from the purchase agreement itself, then research the governing-law reading of those exact words. The reasoning offered is that parties negotiate this language deal by deal, and that carve-outs and quantitative tests are handled differently in Delaware, New York and other jurisdictions. Both the steps and the reasoning come from the closing-checklist skill, which directs Claude's work in the corporate-legal plugin of Anthropic's claude-for-legal repository.